A developer of warehouse barcode-scanning software is putting together a slide titled "Where typed words go" for a lunchtime talk about Claude Enterprise. Her company encrypts its Claude data with a key it controls, an arrangement called a customer-managed encryption key (CMEK), and she needs examples of searches whose text travels in a web address.

Two kinds are named. The first is any search box that looks up items such as projects, artifacts, or members by name, on the web and in the apps. The second is chat search in Claude for iOS before 1.260916 and Claude for Android before 1.261123. Both send the typed terms in the request URL, so the terms might be recorded in logs outside the company's key.

Her slide should say "for example" above the two items, because they are examples and might not be the only such searches.